**We keep `MaxTokens` tiny in our Go service because replies are short. That can't affect compaction, right? The API would complain if it did.**

It does affect it, and nothing will complain. With threshold compaction on the Claude Messages API (beta, header `compact-2026-01-12`), where the API summarizes older context automatically at a token threshold, the request's `max_tokens` limit caps the summary too. Set it too low and the summary can come back cut off or be missing entirely, while the API returns no error.

The field is `MaxTokens` in Go and C#, and `maxTokens` in Java and PHP. Size it for the summary, not only the reply. On Claude Opus 5.6, that means at least 16,000, or at least 64,000 with a streamed response at `xhigh` or `max` effort.